**Windows rules that stop at the Linux shell**

Jun, a desktop administrator, rolled out Claude Code policy to Windows PCs through the registry. A backend developer who works inside WSL then mentions that none of the restrictions seem to reach her.

That is the default. Claude Code in WSL reads managed settings, the organization's policy, only from the Linux path `/etc/claude-code`. To extend the Windows registry and `C:\Program Files\ClaudeCode` policy to WSL on the same machine, Jun sets `wslInheritsWindowsSettings: true` in either admin-only Windows source: `HKLM\SOFTWARE\Policies\ClaudeCode` or the file `C:\Program Files\ClaudeCode\managed-settings.json`. In the file, the entry looks like this:

```json
{
  "wslInheritsWindowsSettings": true
}
```

The HKCU user registry key is not one of those admin-only sources, so the setting belongs in HKLM or that file.